# From inquiry to price: an RFQ's path through Claude for Manufacturing

Claude for Manufacturing is an Anthropic plugin in the `claude-plugins-official` repository, published as a reference implementation that is not actively maintained and is provided as is. Its README describes how a request for quotation (RFQ) moves from arrival to a revised price.

**Stage 1: the inquiry arrives.** Saying "An RFQ came in" starts `customer-inquiry-intake`. The RFQ may be a drawing package, a 40-line spreadsheet, a portal export, a phone photo of a marked-up print or a forwarded thread. The skill pulls it into one consistent form, and each field names its file and page. Requirements that were never stated are kept apart from those stated two different ways.

**Stage 2: bid or no-bid.** The job is checked against what the plant can build, and any failing constraint is named. The skill recommends; a person decides.

**Stage 3: modeling, when the RFQ is a drawing.** The quoting chain builds the part in Autodesk Fusion from the dimensions, tolerances and notes, then shows the model, tolerance reading and operation list for a yes. Setup hours and cycle time per operation come from the CAM (computer-aided manufacturing) toolpath where cutting data is on file, and from the part's features otherwise. With no Fusion, the chain still runs "a rung down the ladder" and says so.

**Stage 4: pricing.** `quote-build` uses the material price actually paid on a named purchase order instead of a standard cost. Labor and machine time follow the routing, setup is re-amortized at every quantity break, and margin has its own line. The date is checked against real shop load before any commitment.

**Stage 5: the counteroffer.** If the customer comes back on price, the same quote is revised in place, with a record of what moved and why.